**I was about to create a Compliance API key to read our Activity Feed, but we're on Claude Platform on AWS. Same process?**

Skip the key. Claude Platform on AWS doesn't use a Compliance API key for this. You sign every Activity Feed request with your AWS credentials instead. Permission comes from IAM, and the principal making the request needs this action:

```
aws-external-anthropic:ListComplianceActivities
```

The Activity Feed is the Compliance API feed that carries `anthropic_access` events, the Access Transparency records of someone at Anthropic viewing your data. The Compliance API itself still has to be on for your organization before you can read those events.